**What is Claude for Legal, and which areas of law does it cover?**

Claude for Legal is the GitHub repository anthropics/claude-for-legal. It collects reference agents, skills and data connectors for the legal workflows that its README describes as the ones "we see most." Nine of those areas are fields of practice: in-house commercial, privacy, product, corporate, employment, litigation, regulatory, AI governance and IP. A tenth is the learning side of the practice, which means law school clinics and students. The README adds a condition that applies across all of these areas: every output from the plugins is a draft for attorney review, not legal advice.